A genealogy site transcribes old letters with `claude-opus-4-6` and writes family summaries with `claude-opus-4-8`. The developer has been guessing from the names whether the two jobs draw on the same capacity.

The Rate Limits API replaces the guess with a lookup. Model rate limits are grouped: several model versions share a single set of limits in a `model_group`, whose `models` list names every model ID and alias counted against it. In the Python SDK, with an Admin API key in `ANTHROPIC_API_KEY`:

```python
client = anthropic.Anthropic()

for entry in client.organization.rate_limits.list():
    if entry.models and "claude-opus-4-6" in entry.models:
        print(entry.models)
```

If `claude-opus-4-8` appears in the printed list, both jobs count against the same limits. The `entry.models and` check is needed because non-model groups, which cover the Message Batches API and the web search tool, have `models` set to `null`. They also have no `display_name`.